Refresh tokens, client secrets and scopes each get one rule when a Zoom Team Chat integration uses OAuth for authorization. A developer should encrypt refresh tokens at rest so that they are stored securely, respond to a leaked client secret by rotating it, and choose least-privilege scopes, which grant no more access than the app requires. These three practices come from the team-chat security guidance in the Zoom plugin, a partner-built Claude plugin in the anthropics/knowledge-work-plugins repository.